Suppose a Slack user writes `@databot what's driving Q1 revenue?` and attaches `sales.csv`. The file is uploaded, an agent session begins, progress appears in the thread while the agent works, and the completed report arrives as a thread reply. If the user asks a second question in that thread, it goes to the session that is already open. This is the flow of the Python bot in the Claude Cookbook recipe "Build a Slack data analyst bot with Claude Managed Agents", dated April 8, 2026.